**Decision guide: which Claude API Service Accounts endpoint fits the task**

One condition applies before any choice is made. All of the Service Accounts endpoints in the Claude API, which sit under `/v1/organizations/service_accounts`, demand an OAuth access token scoped to `org:admin`. A caller holding only an Admin API key cannot use them, since such keys are not accepted.

In the paths below, `{service_account_id}` is the identifier of the service account and `{workspace_id}` is the identifier of a workspace.

**If the task concerns the account itself:**

- To read a single account, call `GET /v1/organizations/service_accounts/{service_account_id}`.
- To modify it, call `POST /v1/organizations/service_accounts/{service_account_id}`.
- To archive it, call `POST /v1/organizations/service_accounts/{service_account_id}/archive`. Archiving is done with POST, not DELETE.

**If the task concerns the account's workspaces:**

- To see which workspaces it has, call `GET /v1/organizations/service_accounts/{service_account_id}/workspaces`.
- To add one, call `POST /v1/organizations/service_accounts/{service_account_id}/workspaces`.
- To take one away, call `DELETE /v1/organizations/service_accounts/{service_account_id}/workspaces/{workspace_id}`.

Archiving and removing a workspace act on different things. The archive call targets the service account as a whole, while the DELETE call targets one named workspace on that account. Among the operations listed here, workspace removal is the only one that uses the DELETE method.